The LogRocket plugin for Claude Code supports four kinds of work, according to its marketplace listing. Users can investigate user-reported bugs by searching and watching session replays. They can analyze feature usage patterns, identify regressions after deployments and surface high-impact issues. The listing states that all four can be done without leaving the terminal.